**How would I pull only the plugins that were made during one month?**

Use the creation-time filters on the List Plugins endpoint, `GET /v1/organizations/plugins`, part of the Plugins API for Claude Enterprise organizations (not Claude Console organizations or those with HIPAA readiness enabled). Four optional query parameters are available: `created_at[gt]`, `created_at[gte]`, `created_at[lt]` and `created_at[lte]`. Each takes an RFC 3339 timestamp, and you can combine them to form a range.

For March 2026, pair an inclusive lower bound with an exclusive upper bound:

```
created_at[gte]=2026-03-01T00:00:00Z
created_at[lt]=2026-04-01T00:00:00Z
```

A single bound also works on its own, for example when you want everything created after a given moment.